A user on a third-party (3P) deployment of Claude Desktop may want Chat to read files from a project folder and find that a folder added long ago is unavailable. The remedy has two steps: add that folder to the project a second time, then begin a new chat. The feature behind this is read-only project folder access in Chat, which arrived in v2.19675.1 on 2026-10-05 and covered only folders added after that update. The access was for reading, not for changing the folder's contents.